An off-by-one bug surfaces in a weather alert service's tooling. The code looks up records of Anthropic staff views in the organization's signed log, lands one entry away each time, and crashes on some records entirely.

Both symptoms trace to one field on Access Transparency `anthropic_access` activities in the Compliance API Activity Feed:

```json
{
  "transparency_log_leaf_index": 41
}
```

This integer is the event's position in the organization's transparency log, a beta feature that keeps an append-only, signed record which can be verified independently of Anthropic's serving systems. The position is zero-based, so index 41 is the 42nd entry. Code that counts from one misses it.

The crash comes from assuming that the field always exists. `transparency_log_leaf_index` is present whenever the event has a leaf, meaning an entry in the log, and absent otherwise, so the code must check for it first.